An operations console at a hotel group holds one stored credential beginning with `sk-ant-admin01-`, and its developer plans two new buttons: one to show a staff member's Cowork conversation and one to edit it. The first button returns 403 Forbidden in testing. That status is expected from the Compliance API session endpoints on Claude Platform, because neither the local family (sessions on users' machines) nor the remote family (sessions in the cloud) is available to Admin API keys (`sk-ant-admin01-...`). The console needs a Compliance Access Key with the `read:compliance_user_data` scope, in a Claude Enterprise organization. The edit button cannot be built on these endpoints with any key, since both families are read-only: they list sessions and return transcripts.